# Pull Request Review: A Per-Turn Tuning Layer for a Claude API Agent

*The change adjusts request parameters on each turn according to step difficulty. The agent relies on prompt caching, which bills an unchanged request prefix at the cheaper cache-read rate.*

**Blocking: per-turn parameter changes.** The layer varies top-level `effort` and `thinking` between requests. Either one should be treated as restarting the cache. It also switches `speed`, sets a structured-output format late in the task and revises the task budget, and each of those breaks the cache too. The line that sends the model's default `effort` explicitly is harmless, as that matches omitting it.

**Caution: the proposed alternative.** The author suggests per-message effort instead. That keeps the cache only if both the model and the `thinking` setting we send accept it. Any other combination gets a 400 error, so confirm support for our pairing first.

**Not an issue: earlier reasoning.** Some models run the preserved-thinking check, which validates earlier thinking blocks against `system`, `tools` and earlier messages. It ignores `effort`, `max_tokens`, `tool_choice` and `cache_control` markers, so a top-level `effort` change costs cache without failing the check. The set of checked models and the result of a failure vary by release.

**Request: add cache diagnostics.** Where the platform offers the feature, include a `diagnostics` object on every request. The first carries:

```json
{"diagnostics": {"previous_message_id": null}}
```

Later requests set `previous_message_id` to the previous response's `id`. The response's `diagnostics` object names where the two requests diverged, with no payload logging required. Use it first when hunting a breaker; on platforms without it, diff the request payloads.